# Decision guide: switching off things that Claude Code loads or does on its own

Claude Code has several built-in behaviors that an environment variable set to `1` turns off. Start from what you want to stop.

**Do you want the session to stay on its model when a safety classifier flags a request?** Claude Code can switch models automatically in that case, a behavior controlled by the `switchModelsOnFlag` setting. Choose `CLAUDE_CODE_DISABLE_REFUSAL_FALLBACK` to turn the switch off through the environment.

**Should your shell startup files wait until after the permission prompt?** Claude Code has a head start that can run those files while Claude is still writing the first Bash command of the session, ahead of that command's permission prompt. Choose `CLAUDE_CODE_DISABLE_SHELL_HEAD_START`, available in Claude Code v2.1.327 or later. On Windows it also stops PowerShell's early start.

**Should the session ignore skills that an operator installed for the whole machine?** Those come from the system-wide managed skills directory. Choose `CLAUDE_CODE_DISABLE_POLICY_SKILLS` to skip loading from it, for example in a container or CI session that shouldn't have operator-provisioned skills.

**Should `/ship` and `/steward` be unavailable?** One variable covers both commands: `CLAUDE_CODE_DISABLE_SHIP`, which needs Claude Code v2.1.331 or later.

After choosing, decide how long the change should last. A variable exported in a shell lasts for that terminal session:

```bash
export CLAUDE_CODE_DISABLE_SHIP=1
export CLAUDE_CODE_DISABLE_SHELL_HEAD_START=1
claude
```

To keep it for every session on macOS, Linux, or WSL, put the `export` line in `~/.bashrc`, `~/.zshrc`, or your shell's profile file.